# Beta, out of beta, legacy: reading status labels on Claude Platform

Anthropic attaches status labels to Claude Platform features. The releases of October 20 to 29, 2026 supply examples of three of them.

## Beta

Three organization-level APIs entered beta, each with its own beta header and its own conditions.

- **Organization webhooks** joined the Admin API on October 20 with the `webhooks-2026-10-07` header. The `/v1/organizations/webhooks` endpoints register webhook endpoints for two event types: Anthropic restricting or banning one of your user profiles (the records that identify your end customers), and that restriction or ban ending. Access had to be requested from your Anthropic account team.
- **The Claude Tag API**, which manages Claude Tag settings in Slack, opened to Claude Enterprise organizations only on October 23. It took the `experimental-claude-tag-2026-10-21` header and an Admin API key with the `read:claude_tag` or `write:claude_tag` scope, created in claude.ai by the primary owner.
- **The Usage and Cost Analytics API** launched on October 29 with the `analytics-usage-cost-2026-08-24` header, reporting token usage and cost for both Claude Console and Claude Enterprise organizations.

## Out of beta

Inference hooks shed the beta label for Claude Enterprise organizations on October 20.

## Legacy

On October 29 the Usage and Cost API was marked legacy, together with four Claude Enterprise Analytics API endpoints: `usage_report`, `cost_report`, `user_usage_report` and `user_cost_report`. All of them remained supported, and each of the two groups received its own migration guide.

Cost reporting therefore carried two labels at once on October 29: the newer API was in beta, and the older interfaces were legacy but supported.